**Map, never normalise: how Claude for Manufacturing records supplier bids**

Claude for Manufacturing, a plugin in Anthropic's claude-plugins-official repository, includes a skill called supplier-quote-request. Its reference file `bid-comparison.md` covers what happens once suppliers have answered a quote package. The work falls into three steps: step 11, "Ingest each bid"; step 12, "Compare, in code"; and step 13, "Recommend, then record the buyer's decision". Returned bids go into one record shape, defined in `shared/contracts/supplier-bid.md`. The comparison is computed from that shape, and the buyer makes the decision.

In step 11, Claude is told to read every bid into a supplier bid record. A bid may come as a PDF, an email, a spreadsheet or pasted text, and each response gets exactly one record, in which every value carries its `source_ref`. The governing rule is "Map, never normalise", which means that the record holds what the supplier stated.

Prices show the rule clearly. A lot price is not a unit price, so a quote of "$410 for 200" goes into `as_quoted` while `unit_price` stays null. Dividing that figure is the normalising work that the mandated bid format exists to spare the buyer. When a supplier has folded tooling into the piece price, the record says `tooling_in_unit_price: true`. It does not record a tooling price of zero.

The same discipline applies to vague or missing terms. "About a week" is not a lead time measured from a named event, so the words are kept and the split lead-time fields are left null. A bid that says nothing about the quality clauses is recorded as `not_stated` and is never treated as having accepted them. A bid that names no currency gets a null currency, and none is assumed.